**`context.route` with `_guard` in a Python browser toolset driver**

`context.route("**/*", self._guard)` registers a request hook on a Playwright browser context. In a driver for the beta browser toolset of Anthropic's Python SDK, a class extending `BetaAbstractBrowserToolset20260801`, `_guard` aborts a refused request with `"blockedbyclient"` and lets the others proceed through `route.continue_()`. It relies on `is_allowed`, the function shared with the URL policy; the version below is an example and not production grade.

```python
import re
from urllib.parse import urlsplit

ALLOWED_HOSTS = ("example.com", "iana.org")
SCHEME_PREFIX = re.compile(r"[a-z][a-z0-9+.-]*:", re.IGNORECASE)


def is_allowed(url: str) -> bool:
    if url.lower() == "about:blank":
        return True
    with_scheme = url if SCHEME_PREFIX.match(url) else f"https://{url}"
    try:
        parts = urlsplit(with_scheme.replace("\\", "/"))
    except ValueError:
        return False
    host = parts.hostname or ""
    listed = any(host == name or host.endswith(f".{name}") for name in ALLOWED_HOSTS)
    return parts.scheme in ("http", "https") and listed


class MyBrowser(BetaAbstractBrowserToolset20260801):
    ...

    # Registered with context.route("**/*", self._guard)
    def _guard(self, route):
        if not is_allowed(route.request.url):
            return route.abort("blockedbyclient")
        route.continue_()
```